**Questions and answers on attribute types under `tools` in `anthropic_beta_agent`**

`anthropic_beta_agent` is a data source of Anthropic's Terraform provider (`anthropics/anthropic`, public beta). It reads a Claude Managed Agents agent, and the answers below cover the custom tool and MCP toolset entries in its read-only `tools` list.

*What does an MCP toolset entry contain?*
`tools.mcp_toolset` has three read-only attributes, each of a different kind. `mcp_server_name` is a String, `default_config` is a nested attributes object, and `configs` is an attributes list.

*What is inside one item of `configs`?*
An item of `tools.mcp_toolset.configs` has a String called `name`, a Boolean called `enabled` and a nested `permission_policy`, which is the permission policy for tool execution. All three are read-only.

*Does `permission_policy` change shape from place to place?*
It has one shape under `tools.custom`, `tools.mcp_toolset.configs` and `tools.mcp_toolset.default_config`. Each of those policies offers `always_allow`, `always_ask` and `auto` as read-only nested attributes.

*Do `always_allow`, `always_ask` and `auto` hold further fields?*
Their nested schemas are empty. A path such as `tools.mcp_toolset.configs.permission_policy.always_ask` lists no attribute of its own, and the same holds for the other two names in each location.

*Is a custom tool's parameter schema nested in the same way?*
No. `tools.custom.input_schema` is the JSON Schema for the custom tool's input parameters, and its type is String. Unlike `permission_policy` or `default_config`, it is not a nested attributes object.